`plansDirectory` is a Claude Code setting that names the directory for plan files. In a team's `.claude/settings.json`, which sits at the top of the repository and is committed, the value `"./plans"` keeps those plan files inside the repository. It is a top-level key, alongside others such as `permissions` and `hooks`.

```json
{
  "plansDirectory": "./plans"
}
```